A manuscript-analysis service for novelists checks uploads with a word count before sending them. Its rule of thumb, written for an older Claude model, allows 750,000 words for a 1M-token context window. The developer is now switching to Claude Fable 5.2 and has an author's 700,000-word series waiting in the queue.

The rule needs updating because the tokenizer, which divides text into tokens, has changed. On the current tokenizer, introduced with Claude Opus 4.7, 1M tokens is roughly 555k words or 2.5M Unicode characters. Models before Claude Opus 4.7 fit about 750k words in 1M tokens.

Under the old estimate the series passes the check. Under the current one it is well beyond what the 1M-token window of Claude Fable 5.2 holds, so it has to be divided. Both figures are approximate, so the developer should set the new threshold with some margin below 555k words.